Working with `.lua` files in Claude Code is enough to activate the Lua Language Server automatically, provided that the plugin integrating it has been installed first. Installation is the condition, and work on a file with the `.lua` extension is the trigger. The plugin in question, listed in the Claude marketplace, is Lua LSP.